Ravi has kicked off a release and keeps switching back to Claude Code every few minutes to type the same question about whether it has finished. He even set a kitchen timer to remind himself.

The timer can go. `/loop` is a skill bundled with Claude Code that runs a prompt repeatedly while the session stays open. Its form is `/loop [interval] [prompt]`, so the interval comes first and the instruction follows:

```
/loop 5m check if the deploy finished
```

Here `5m` is the interval and the rest is the prompt that Claude runs each time. The skill also answers to the alias `/proactive`.

The repetition lasts while the session stays open, so Ravi leaves that Claude Code session running while he works on something else.